**Reading the samples out of a Zoom raw audio callback**

Writing captured audio to a file takes a pointer to the samples and a count of bytes. In the Zoom Video SDK for Windows, both come from the `AudioRawData` object delivered to a raw audio callback. The pointer to the PCM sample buffer is a `char*` obtained from `GetBuffer()`, and the byte count is an `unsigned int` obtained from `GetBufferLen()`. The Zoom plugin's capture example uses them together, where `m_outputFile` is a `std::ofstream` opened in binary mode.

```cpp
char* buffer = data->GetBuffer();
unsigned int length = data->GetBufferLen();

if (m_outputFile.is_open() && buffer && length > 0) {
    m_outputFile.write(buffer, length);
}
```